Components that restart after you stop them, or edits that get reverted, can disrupt an install of the `cma-egress` proxy for self-hosted Claude Managed Agents on Kubernetes. A deployment manager such as Argo CD can cause both through its automated sync, so disable that before beginning. Re-enable it only once two things hold: the deployment is fully running, and the tool's own definition of it agrees with the deployed state.